**Q: How does the research-agent demo wire up its tool tracking? Does it only see calls after they finish?**

It sees both sides of a call. The Multi-Agent Research System in `anthropics/claude-agent-sdk-demos` uses SDK hooks that intercept every tool call before and after execution. The demo illustrates the pattern with this Python snippet:

```python
hooks = Hooks(
    pre_tool_use=[tracker.pre_tool_use_hook],
    post_tool_use=[tracker.post_tool_use_hook]
)
```

The `pre_tool_use` list holds `tracker.pre_tool_use_hook`, which runs before a tool executes. The `post_tool_use` list holds `tracker.post_tool_use_hook`, which runs afterward. With these hooks the demo tracks which agent made each call, the tool name, the timestamp, and the input parameters and results.